An account manager is preparing material for a customer while nobody has yet confirmed whether suspect parts went out on orders that show as partly fulfilled. She would prefer to write that nothing shipped. The NCR (nonconformance report) contract in the claude-for-manufacturing plugin, from the anthropics/claude-plugins-official repository, does not allow that. An escape means parts are at or past a customer. The field `escape_possible` is true when `escape_occurred` is false only because a customer location is `checked: false` and the evidence makes shipment plausible.

In that case the `root-cause-capa` skill carries two things forward: the conditional customer notification, which says it goes only if the shipment check finds parts shipped, and the shipment check itself, named in `verify_shipment_action`. No customer-facing pack treats the escape as ruled out. The contract's reason is that silence on a plausible escape lets a contractual clock run out unnoticed.